The `meeting-sdk/linux` skill of the partner-built Zoom plugin for Claude defines a skill chain, a set of skills combined for one meeting-bot task. Meeting SDK Linux is primary and handles the visible participant, the join flow and raw recording control. The `zoom-rest-api` skill is added when the bot must fetch OBF or ZAK tokens (used to join external meetings), schedule meetings or enable account-side cloud-recording settings. The `zoom-webhooks` skill is added when Zoom cloud recordings must be retrieved after the meeting ends.